**Grounding rules, the data fence and the extraction prompt in commerce-agents**

For the earlier models, the shopping agent core in anthropics/commerce-agents, Anthropic's repository of Claude-based commerce agents, keeps grounding rules in three areas: policy, order and catalog. They are stored in `grounding.py`. A developer searching instead for the extraction prompt or for the fence named `storefront_data` should open `fencing.py` and `memory.py`. All three files are modules of the `shopping_agent` package at `shopping-agent/core`.